The beta of Enterprise Frontier Safeguards (EFS), including EFS on Claude Models on Google Cloud (Anthropic managed), is available under your agreement with Anthropic. Agreements of that kind include the Internal use only terms, the [Commercial Terms of Service](https://www.anthropic.com/legal/commercial-terms) and the [Service Specific Terms](https://www.anthropic.com/legal/service-specific-terms). EFS has beta status, so treat it as a beta feature when you plan its use.